Before a quote or other work goes to a customer or supplier, the person responsible is meant to review and approve it. For a quote, checking and releasing falls to the estimator, and for a corrective action report, verifying the fix falls to the quality engineer. Reviewers get help from links that Claude can provide from figures and claims to the data and documents behind them. Anthropic built this final review step into the skills of Claude for Manufacturing.